A fitness-tracking app written in Java sends free-text workout logs to Claude and wants each one back as a `Workout` object. The developer is about to hand-write a list of fields for the prompt, mainly to keep an internal counter out of the reply.

Structured outputs in the Claude Java SDK make that list unnecessary. Pass the class to `outputConfig(Class<T>)` and the SDK derives the JSON schema, the description of the reply's shape, from the class. By default, every property represented by a `public` field or a `public` getter method goes in, and non-`public` fields and getters stay out.

```java
static class Workout {
    public String activity;
    public int minutes;
    private int syncAttempts;
}
```

Here the schema holds `activity` and `minutes` but not `syncAttempts`. Jackson annotations override the default: `@JsonIgnore` drops a `public` member, and `@JsonProperty` adds a non-`public` one.